**We switched the client we give to `Anthropic(...)` over to `httpx2` for SDK 1.x. Our tracing wrapper sits inside that client, so I assume it can stay on `httpx`?**

It has to move too. With the `anthropic` Python SDK 1.x, your own HTTP middleware must be re-based onto `httpx2`, the maintained `httpx` fork, along with the outermost object. Check four places:

- transport subclasses such as `class TracingTransport(httpx.BaseTransport)`, which should inherit from `httpx2.BaseTransport`
- the inner `httpx.HTTPTransport()` that a wrapper delegates to
- any `httpx.Auth` flow
- type annotations on `event_hooks` callables

Pay particular attention to the inner transport. A wrapper that still delegates to an old-`httpx` transport hands the SDK old `httpx.Response` objects, even when the wrapper class and the client around it have both been converted.